**How many revision rounds does an Outcome get?**

Does the grade-and-revise loop in Claude Managed Agents run until it passes, or is there a limit?

There is a limit, and you control it with `max_iterations` on the `user.define_outcome` event, part of the Managed Agents beta. The default is 3 and the maximum is 20. The loop consists of a writer agent producing an artifact and a grader agent checking it against your rubric, repeated up to that cap.

The research-brief example in the Claude Cookbook uses 5, because its rubric is strict and the writer needs room to revise:

```python
{
    "type": "user.define_outcome",
    "description": TASK,
    "rubric": {"type": "text", "content": RUBRIC},
    "max_iterations": 5,
}
```

`TASK` and `RUBRIC` are the task and rubric strings. A higher cap won't help if the grader raises the same kind of issue on every pass.